Access to Jira and Confluence can be added to Claude Code with a single server. A developer who wants Claude to work with either service connects it through the Model Context Protocol (MCP), the protocol by which Claude Code talks to external tools and services. The popular MCP server that covers both Jira and Confluence is mcp-atlassian.